To value a company with a discounted cash flow model whose terminal multiples come from comparable companies, a user of the financial-analysis plugin in Anthropic's anthropics/financial-services repository passes a company name or ticker to the DCF slash command. If that argument is left out, Claude is told to prompt for it with the question "What company would you like to value?" The command lives in the file `commands/dcf.md`, which describes it as "Build a DCF valuation model with comps-informed terminal multiples".